A property manager has his maintenance log open inside Claude, next to his chat. One entry lists the wrong unit number, and he would rather describe the fix in a sentence than edit it by hand, but he also wants to watch it happen and keep the final say.

Claude's interactive connectors allow this. When a connected tool is open in Claude, which requires a connector that supports opening the whole tool, he can ask Claude to change a page, row, or file he has open. The change appears in the tool as Claude makes it, so he sees the row update in front of him.

Approval works in a way he already knows: according to Anthropic's changelog, he approves these actions the same way he approves a connector's actions.